**Four Claude Code variables compared, as of version 2.1.323**

The Claude Code 2.1.323 changelog names several `CLAUDE_CODE_` variables. These four differ in who sets them and under what condition they matter.

| Variable | Who or where | Effect | Condition |
|---|---|---|---|
| `CLAUDE_CODE_AUTO_MODE_MODEL` | Managed settings | Supported for Claude Desktop sessions on third-party providers | Takes effect once Claude Desktop includes 2.1.323 |
| `CLAUDE_CODE_DISABLE_AGENT_PROGRESS_SUMMARIES` | Set to `1` | Turns off subagent progress summaries and the requests that write them | Available since 2.1.318 |
| `CLAUDE_CODE_RESUME_HINT_COMMAND` | A program that starts Claude Code | The exit hint names that program's own resume command | Added in 2.1.323 |
| `CLAUDE_CODE_AUTOMOUNT_ROOTS` | Linux | Identifies an autofs map root | For a root deeper than one folder below `/` |

Timing separates the first two. The progress-summary switch was already working five version numbers before the 2.1.323 changelog listed it, whereas the auto mode model support needs a Claude Desktop release that includes 2.1.323 before it applies. Turning the summaries off takes one line:

```bash
export CLAUDE_CODE_DISABLE_AGENT_PROGRESS_SUMMARIES=1
```

The last variable accompanies a start-up improvement. On Linux machines where `/home` is an autofs map, Claude Code 2.1.323 no longer looks up files in `/home` itself. `/home` sits one folder below `/`; when the map root lies deeper than that, `CLAUDE_CODE_AUTOMOUNT_ROOTS` should be set.

The resume hint variable has a different audience from the others. It serves programs that launch Claude Code and have a resume command of their own for users to run.